`get-inventory-levels` is the Shopify call that the inventory-planner skill in Anthropic's Small Business plugin uses for inventory levels per variant per location. According to the skill, the call accepts one `productId` at a time. Claude therefore loops over the products that the run needs, calling it once for each. The skill points to `../../../shared/connector-call-shapes.md` alongside this instruction.